**"Reinstall the sandbox chart": cost and timing**

"Reinstall the sandbox chart" is a recovery for self-hosted Claude Managed Agents on GKE, and it interrupts service: until it completes, no session receives a sandbox. Helm's history is erased, while sandboxes, volumes, and network policies are kept. Begin only after the cluster has stopped listing the Agent Sandbox `v1alpha1` API and you meet the requirements of the `v1beta1` move, such as cluster administrator rights and either Helm 3 or Helm 4.1.1 or later. Rehearse on a staging cluster if you can.